Midway through a tabletop role-playing session, the app's narrator was declined by its first Claude model and answered by a backup. On the player's next move, the request went to the first model again, and so did the move after that. The developer had expected the story to stay with the model that answered.

The app uses client-side fallback, the beta SDK middleware on Claude Platform that retries refused requests on a developer-chosen list of models. The middleware learns which model answered from a state object passed with the request. This app's handler passed none, so nothing recorded the switch, and each turn started over at the first model.

The repair is to keep one state object with the session's conversation and pass that same object with every request in it, from the opening scene onward.